**Honest beginner question: people mention "client-side MCP helpers" in the Anthropic SDK. Are they a server, a client, or something else?**

They are conversion functions. The Model Context Protocol (MCP) has its own types for tools, prompt messages and resources, and the Claude API has different ones. The helpers translate between the two, so you don't have to write that conversion code by hand.

They are for developers who manage their own MCP client connection, for example to use local stdio servers, MCP prompts or MCP resources. The connection itself comes from an MCP SDK for your language, so you install two things: the Anthropic SDK and the MCP SDK. In TypeScript, that means the Anthropic SDK next to the TypeScript MCP SDK:

```bash
npm install @anthropic-ai/sdk @modelcontextprotocol/sdk
```